The Darwinbox MCP server, which connects Claude to the Darwinbox HR platform, supports a set of self-service tasks for employees. As its Claude marketplace listing describes them, employees can check balances, apply for leave or for work from home (WFH), regularize attendance, raise helpdesk tickets and pull payslips. Each of these runs with the employee's existing Darwinbox role permissions.